**Code review: a first attempt at Claude prompt caching (Python, Claude Haiku 4.5 on Vertex AI)**

The pull request claims to enable prompt caching, the feature that lets Claude reuse processing work across requests. It submits this message:

```python
user_message = {
  "role": "user",
  "content": "Hi there!"
}
```

**Comment 1: nothing here asks for caching.** Claude Academy's course on Claude with Google Cloud's Vertex AI teaches that message work is not cached on its own. Someone has to mark a block with a cache breakpoint, which means adding `"cache_control": {"type": "ephemeral"}` to it.

**Comment 2: the string form has nowhere to put the marker.** Writing `content` as a plain string is the shorthand, and it cannot hold a breakpoint. Switch to the longhand, where `content` is a list of blocks:

```python
user_message = {
  "role": "user",
  "content": [
    {
      "type": "text",
      "text": "Hi there!",
      "cache_control": {
        "type": "ephemeral"
      }
    }
  ]
}
```

**Comment 3: this text is still too small.** Caching has a minimum length that varies by model. On Claude Haiku 4.5, content must reach at least 4,096 tokens. The count is the total across all messages and blocks being cached, so no single block needs to hit it alone, but "Hi there!" by itself is far short. Please test with a long prompt.

**Comment 4: a successful response proves nothing about caching.** When content falls below the minimum, Claude processes it normally, skips the cache and returns no error. The test should inspect the response's `usage`. If `cache_creation_input_tokens` and `cache_read_input_tokens` are both 0, nothing was written to or read from the cache.